After Lena, a systems administrator at a design agency, put her company's add-on at the front of Claude Code's running order, her rule limiting employees' own add-ons stopped having any effect. Her managed settings had `"prependPlugins": ["acme-guard@acme-tools"]`.

The cause is that setting `prependPlugins` in managed settings replaces the default list. The add-ons are mods, plugins that run code inside Claude Code, and the built-in guard is the policy mod that Claude Code loads ahead of users' mods. Her list left the guard out, and where the guard doesn't load, none of its options apply, including `allowManagedModsOnly`.

The fix is to name the guard in the list:

```json
{ "prependPlugins": ["acme-guard@acme-tools", "sec-default@builtin"] }
```

Lena doesn't need to add `sec-default@builtin` to `enabledPlugins`, because the guard is built into Claude Code.